Utkarsh Saxena, co-founder and CEO of the Indian legal-tech nonprofit Adalat AI, framed small time savings for judges as a way to add judicial capacity. In Anthropic's case study of the organization he said: "Even saving 30 minutes a day per judge, multiplied across 4,000+ courtrooms, is equivalent to adding hundreds of judges to the system without hiring a single one."